**Q: If my team goes with Claude on Amazon Bedrock, I'm assuming we give up our own logging and access rules and have to learn some unfamiliar SDK. True?**

Neither assumption holds, according to Anthropic. Claude on Amazon Bedrock, where Claude models are fully managed by AWS, provides what Anthropic calls unified governance: customers apply their own policies, logging, and access controls. As for tooling, developers call Claude through the Bedrock SDK, the software development kit for Amazon Bedrock, and integrate it into their team's AWS workflows. Anthropic's "Claude on AWS" page labels this feature "Familiar Bedrock SDK." A team that already works with that SDK uses it to reach Claude as well.